**Rebuilt MCP tunnel images are in our registry. How do I make the Helm chart use them?**

In `values.yaml` for your Claude Enterprise MCP tunnel, set `repository` and `digest` for each image that you built with the forward proxy's certificate authority (CA):

- `tunnel-gateway` goes under `gateway.image`.
- `tunnel-client` goes under `tunnel.client.image`.

Add these beneath the `gateway` and `tunnel` keys already in the file instead of declaring those keys a second time. Name a pull Secret under `imagePullSecrets`, and create that Secret before you deploy. When you render the chart, confirm that the images show your digests. If this install's files don't exist yet, just record each image's repository and digest for now.